Moving a usage report from an SDK to a shell script means taking over chores that the SDK handled silently. For the beta Usage and Cost Analytics endpoints on Claude Platform, the SDKs and the `ant` CLI supply the beta header and retrieve additional pages, by way of `auto_paging_each` in Ruby and `pagingEachItem()` in PHP. With curl, you set `anthropic-beta: analytics-usage-cost-2026-08-24` on each call, including calls for later pages, and you handle the `[]` in parameter names by passing `--globoff`.

```bash
curl --globoff \
  -H "anthropic-beta: analytics-usage-cost-2026-08-24" \
  -H "x-api-key: $ANTHROPIC_API_KEY" \
  "https://api.anthropic.com/v1/organizations/analytics/cost?starting_at=$START&group_by[]=workspace_id"
```